Archiving a Claude Code session, closing the terminal or switching off Remote Control leaves a share link active. So does leaving an organization or being removed from it, in the case of a link shared with **Team** visibility. Someone finishing with a shared session, or about to depart an organization, should end access beforehand by changing the session's visibility to **Private**.